**Strict tool use versus structured outputs after losing forced calls**

Strict tool use keeps a tool's inputs valid against its schema. Structured outputs put the response itself into a fixed JSON shape. On Claude models that don't support forced tool use, and so reject `tool_choice` types `any` and `tool` with a 400 `invalid_request_error`, each feature replaces a different use of forcing. Both are combined with `tool_choice` `auto`. Choose strict tool use when the tool inputs were the concern, and structured outputs when the shape of the answer was.